**Which do I create first in Claude Managed Agents, the expensive research lead or the cheap helper? Python SDK.**

Create the helper first. In a multiagent session (Managed Agents is in beta), the lead's `multiagent` block refers to the worker by ID, and that ID comes from the worker's `client.beta.agents.create` call. A typical two-tier research setup runs the worker on `claude-haiku-5-5` and the lead on `claude-opus-5-6`. System prompts and tools are omitted here:

```python
worker = client.beta.agents.create(
    name="Web researcher",
    model="claude-haiku-5-5",
)
lead = client.beta.agents.create(
    name="Research lead",
    model="claude-opus-5-6",
    multiagent={"type": "multiagent_20261001",
                "subagents": {"type": "enabled",
                              "predefined_agents": [worker.id, {"type": "self"}]},
                "workflows": {"type": "enabled", "predefined_agents": [worker.id]}},
)
```

The roster entry is only a reference. The worker keeps its own model, system prompt and tools, and its tokens are billed at its own model's rates.